**I have a display, a desktop, apps and a loop. What's still missing?**

*My container boots to a Linux desktop and my script calls the Claude API, yet Claude's requests have no effect.*

You still need the tool implementations. In a computer use environment, these are the integration code that translates Claude's abstract requests into actual operations in the virtual environment. A request along the lines of "move mouse" or "take screenshot" only describes an intent, and nothing moves or gets captured until your code performs the matching operation. They are one of five components, alongside the virtual display, the desktop environment, the applications and the agent loop. For working examples, look at the `computer_use_demo/tools` directory of Anthropic's reference implementation at https://github.com/anthropics/claude-quickstarts/tree/main/computer-use-demo.